**Q: I'm debugging an app that talks to several MCP servers, and my logs don't say which server build answered what. Is there a standard place for names and versions?**

Yes, on both sides of the exchange. In Model Context Protocol (MCP) version `2026-07-28`, a client identifies itself with `io.modelcontextprotocol/clientInfo` in the request's `_meta`, and a server identifies itself with `io.modelcontextprotocol/serverInfo` in the result's `_meta`. The fields provide identification and versioning information for display, logging and debugging.

A server's entry in a `server/discover` or `tools/list` result looks like this:

```json
"_meta": {
  "io.modelcontextprotocol/serverInfo": {
    "name": "example-server",
    "version": "1.0.0"
  }
}
```

The client's entry has the same two fields, `name` and `version`. Clients should include it in their requests unless configured not to.